**Q: I was counting on the security scan to vet plugins before we roll them out to the team. Does that still run with the HIPAA configuration?**

It doesn't. Skill and plugin security scanning isn't available while the HIPAA configuration is applied to a Claude Enterprise organization. That configuration is the organization setting that brings Claude Code (local mode) and Cowork (local mode), the sessions that run on a member's own computer, under the Business Associate Agreement (BAA) with Anthropic.

Your organization should therefore review each skill and each plugin itself before providing it to members. The BAA also doesn't cover skills provided by the organization or the organization plugin marketplace, so a reviewed skill or plugin still shouldn't be given protected health information.